During a pilot at a software company, testers report that Claude can't reach the ticketing system the way it did in claude.ai. Lena, the admin, also notices that the roles she defined for contractors haven't carried over. She asks whether the testers skipped a step in the import.

They didn't. When an organization moves from Claude Enterprise to Claude Desktop on 3P, meaning Claude Desktop configured to use a third-party inference provider, connectors aren't imported. They are part of the new configuration, and admins set them up as managed MCP servers.

Custom roles and model access settings also have to be set up again, both at the provider and in the new configuration. Lena lists each connector, custom role, and model access setting in the Claude Enterprise organization and rebuilds them before the next group of users moves.